**Where's the container setting in the Claude API orchestration mode example? I figured the model's shell commands ran somewhere isolated, but I can't find the config.**

There is no such setting, because the example has no sandbox. Orchestration mode is a session-level switch under which the model scouts a task and then fans it out to parallel subagents, and the example gives the model a bash tool for that work. Each command the model writes for that tool executes directly on your own machine.

For local experimentation, pick a directory and environment that you are comfortable exposing. For any use beyond local experimentation, add sandboxing first and adapt the example afterward. The isolation is something you supply yourself.